`--renew-before` is a flag of `setup renew-cert`, the command that issues a new server certificate for an MCP tunnel on Claude Platform (research preview). It takes a duration, and renewal is skipped if the existing certificate has more than that duration remaining. The default is `0`, which means the command always renews.